Organization settings > Security posture is the path in Claude Enterprise where admins see the security controls for Claude for Microsoft 365, which is Claude in Excel, Word, PowerPoint, and Outlook. Anthropic gave this location in its December 16, 2026 Claude changelog entry announcing that the Claude Enterprise security center now covers these controls.